**Claude Science is a research tool**

Claude Science adds tools for scientific research to Claude, such as cleaning data, writing and running code, making figures, reviewing literature, and drafting manuscripts. It is a research tool, and it isn't intended for clinical or diagnostic use. The **Claude Science: Life sciences** plugins cover multidisciplinary fields in biology, chemistry, and clinical research, but Claude Science's intended purpose is still research. Claude can also make mistakes, so its results should be checked before anyone relies on them.